The `exception` event on a Claude for M365 `agent.subagent_stream` span, which records a model request that a tool makes by itself, appears in two situations: a slide's visual check fails, or a PowerPoint slide worker's request fails. Any other kind of failed request on this span type produces no such event. In the OpenTelemetry collector it shows only as an error status and the `error.name` attribute, which holds the exception class name.